In the Helena by Enrich Labs connector, which links Claude to an autonomous AI marketing agent, Helena is the default agent. The Claude marketplace listing says that Enterprise plans can also route requests to four other agents. Angela is for email, Kai is for social listening, Sam is for SEO (search engine optimization) and content, and Paul is for paid advertising.